"We turned on the backup model when the chat started, so it should stay on," reasons the developer of a smart-lock support widget. The first message asks the API to reroute declined questions, but follow-up messages are built without those options.

Server-side fallback, in beta on the Messages API, is set request by request. Every later call in the conversation sends the beta and the `fallbacks` field again. A single Python function for all turns keeps them together:

```python
import anthropic

client = anthropic.Anthropic()

def send_turn(history):
    return client.beta.messages.create(
        model="claude-opus-5-6",
        max_tokens=1024,
        fallbacks="default",
        messages=history,
        betas=["server-side-fallback-2026-07-01"],
    )
```

Here `"default"` retries a refused Claude Opus 5.6 request on the model that Anthropic recommends for the refusal's category; a category without a recommendation stays refused. The `history` list should also keep any `fallback` block, the marker of a handover between models, in the earlier assistant turns.